**Blocking or uncapping a member's usage credits in Claude Enterprise**

To switch off usage credits for one member, send the string `"0"`; to give that member unlimited spending, send `null`. Any other cap is a whole number of minor currency units written as a string, and negative numbers, fractions, or invalid decimal strings are rejected with status 400. All of these values go in the required `amount` field of `POST /v1/organizations/spend_limits`, part of the Claude Enterprise Admin API, which is a public beta for Enterprise plans that have usage credits enabled.

```json
{"scope": {"type": "user", "user_id": "user_01AbCdEfGh"}, "amount": "0"}
```